The `/sprint-planning` skill, part of the product-management plugin in Anthropic's anthropics/knowledge-work-plugins repository, has a standalone mode marked "always works", meaning it needs no connected tools. In that mode it does five things. It defines sprint goals and success criteria, estimates team capacity while accounting for PTO (paid time off) and meetings, scopes and prioritizes backlog items, identifies dependencies and risks, and generates a sprint plan document.